**Can I salvage partial JSON by closing the brackets myself? It's a `response_format` request to Claude over the OpenAI SDK, and `finish_reason` says `"length"`.**

Don't repair it. In Anthropic's OpenAI SDK compatibility layer, a `response_format` request that ends with `finish_reason: "length"` can leave JSON that is cut short or missing altogether. Throw that output away and send the request again with a higher `max_tokens` or `max_completion_tokens`.

If the second attempt ends the same way, stop resending. Compare your prompt with your schema and confirm that both ask for the same keys and values. That check matters because, on models later than Claude 5.5, `"length"` can also mean that the response doesn't match your schema.